**Retrospective: the history trimmer that slowed our Claude API travel planner**

*What happened.* Long planning sessions grew large, so we added client-side code that removed the oldest messages before every call to the Claude API. Sessions got smaller, yet users waited longer for replies to begin.

*How we found it.* Two engineers had reviewed the change and seen the caching setup untouched. That review could not tell us whether prompt cache hits were occurring, because hits have to be verified from usage data. The usage data showed cache reads falling once trimming started. Had the cause been less obvious, cache diagnostics would have been the next step, since they show what changed when reads drop for no visible reason.

*Cause.* The prompt cache reuses an unchanged prefix, the start of the request. Trimming on the client every turn edited that prefix every turn, so the cache restarted on each call.

*Fix.* The Claude API offers two server-side ways to shrink history. Context editing clears older content, and server-side compaction summarizes it. Either one restarts the cache only at the moment it clears or summarizes. We chose context editing, set out to clear enough at once to make each restart worthwhile, and checked recall of early trip details on our eval.

*Follow-up.* Another function still edits past turns. The Claude API checks certain history edits under preserved thinking, so we are reviewing whether that function needs migrating to preserved thinking.